**Is there an SDK method for queue stats, or must I hand-roll HTTP?**

*I assumed self-hosted Managed Agents queue monitoring was REST-only.*

The SDKs and the CLI wrap `GET /v1/environments/{environment_id}/work/stats` under their beta namespace. Java and Rust use `client.beta().environments().work().stats()`, Go and C# use `client.Beta.Environments.Work.Stats()`, PHP uses `$client->beta->environments->work->stats()`, and the terminal command is `ant beta:environments:work stats`. Python, TypeScript and Ruby share `client.beta.environments.work.stats()`.

In Python, pass the environment ID and read the fields as attributes:

```python
import os

import anthropic

client = anthropic.Anthropic()

stats = client.beta.environments.work.stats(os.environ["ANTHROPIC_ENVIRONMENT_ID"])
print(f"depth={stats.depth} pending={stats.pending}")
```

Run it from monitoring tooling outside the worker host, with your organization API key.